**Can a fallback entry carry its own `messages`, so the second model sees a reworded conversation?**

It can't. In server-side fallback (Claude API beta `server-side-fallback-2026-07-01`), each item of the `fallbacks` list names a model to try after a refusal, and it supports five fields only: `model`, `max_tokens`, `output_config`, `speed` and `thinking`.

Setting a field that only the request can set returns a 400 `invalid_request_error`, which names the offending field and repeats the allowed ones:

```text
fallbacks.{index}: '{field}' is not a supported field. Supported: model, max_tokens, output_config, speed, thinking.
```

`{index}` tells you which entry is at fault. Remove the field from that entry, and set it on the request if you need it.